**Running a large number of subagents together in Claude Code**

When a job in Claude Code calls for many subagents rather than one, a single script can run them all and hand back a single result. Claude is the author of that script. This capability is called dynamic workflows. It builds on subagents, the Claude Code feature that offloads work to isolated context: an individual subagent returns a summary of its task, whereas a dynamic workflow drives many of them and returns one result for the whole run.